A mid-conversation system message is the place for harness notices, such as reminders, on Claude Sonnet 5.5 and Claude Haiku 5.5. It comes after the `user` message that holds the tool results. The user's own words go in a `text` block in that `user` message, and a notice never shares a block with them. Both forms only append, so neither affects the preserved-thinking check, which verifies that the conversation before a replayed thinking block is unchanged.

```
user message:   tool_result block(s), then text block with the user's words
system message: harness notice
```